**Connected, but I can't send anything**

*`ant beta:sessions connect` shows me an old Claude Managed Agents session, yet it won't let me message the agent. Bug?*

Probably not. When a session is `terminated` or has been deleted, the `ant` CLI's terminal view is read-only, so check whether that describes yours.

With a session that's still active, the view displays the conversation live: messages and tool calls, each call listed with its duration and its outcome. A status bar tells you which of three states the session is in: running, idle, or waiting for your approval. For a terminated or deleted session you can read what the view shows, but you can't steer the agent from it.